**Letting Claude Desktop register its own OAuth client through configuration**

An administrator who deploys Claude Desktop with an MDM or bootstrap configuration can have the app register itself at a managed MCP server's identity provider. The app uses dynamic client registration, and the result is a public client with one redirect URI, which is normally `http://127.0.0.1:53280/callback`. The same behavior starts by default when a server asks for authentication and its `http` or `sse` entry lacks all three of `oauth`, `headersHelper` and an `Authorization` header. To request it explicitly, the `managedMcpServers` entry carries:

```json
"oauth": true
```